Members of a climbing gym can ask a chat assistant for money back on unused passes, subject to a staff member's okay that may take an hour. The developer needs a refund tool that can't fire early.

With async tools on the Claude Messages API, the approval request is answered with `status: "running"` and Claude keeps working, so it can attempt the refund before staff agree. A safe design is an `issue_refund` tool that takes only the refund's ID. The function behind it looks up that refund's approval and, if there's none, returns a result with `status: "failed"`. In Python:

```python
def issue_refund(refund_id):
    if refund_id not in staff_approvals:
        return "failed", "No approval is on record for this refund."
    ...
```

The first value becomes `status` on the `tool_result` block, which can't also have `is_error`. Only staff actions fill `staff_approvals`.